To keep Claude Science plugin use in a filtered Claude Enterprise report, check whether the product filter names `chat_cowork_unified`, `cowork`, or `chat`. On December 18, 2026, Anthropic reported that part of that use had stopped counting under those products, both in the Claude Enterprise Analytics API's usage and cost reports and in the Usage and Cost Analytics API. Past usage kept its original product. The value to add brings in the Claude Science app as well, and it is `science`.